**"Feeling around" the edge of Claude's capabilities**

"Feeling around" the edge of Claude's capabilities is a practice with three parts: try something, see where it stops working, and ask Claude why. It is a helpful skill to build because capabilities change all the time. The lesson "Give Claude persistent context" in Claude Academy's "AI Fluency for Scientists (beta)" practices it by giving Claude an instruction and checking whether it carries over to a new chat.